The "Fix" button on a Claude Security finding opens Claude Code to fix that specific vulnerability. Tracking continues after the fix starts: Claude checks open findings against the code that changed and marks a finding fixed when its fix lands. A fixed status is not final, because the finding reopens automatically if Claude later finds the issue again. Claude Security is a beta capability in Claude.ai for Claude Enterprise accounts.